**`JsonSchemaLocalValidation.NO`**

`JsonSchemaLocalValidation.NO` turns off local schema validation, the check that the Claude Java SDK makes on a structured outputs schema without sending a request. It is meant for compatibility issues: an outdated SDK version might reject a schema that the API's remote validation accepts. Import `com.anthropic.core.JsonSchemaLocalValidation` and pass the value to `outputConfig` on the request builder, after the schema class (here `BookList`):

```java
.outputConfig(BookList.class, JsonSchemaLocalValidation.NO)
```